**`provider_config.region` and bucket activation**

`provider_config.region` records which AWS region holds the Amazon S3 bucket that you register through the Claude Admin API, for example `us-east-1`. Anthropic must support the region you name. The value also has to be accurate: for customer-owned storage in Enterprise Frontier Safeguards (EFS, beta), activating the bucket fails when the bucket is located somewhere other than the registered region. Check the field before sending the registration request.